**`discovery_base`**

`discovery_base` is the optional companion field of `discovery`, the default JWKS mode for Workload Identity Federation issuers on Claude Platform. Set it when the discovery URL differs from `issuer_url`:

```json
{ "type": "discovery", "discovery_base": "https://..." }
```

Anthropic requests `<discovery_base or issuer_url>/.well-known/openid-configuration`, takes `jwks_uri` from that document, and downloads the JWKS (public key set) from it. The mode suits identity providers that serve standard OIDC discovery on the public internet, which most managed providers do, including EKS, GKE, Cloud Run, GitHub Actions and Entra ID.